An access request at https://claude.com/form/claude-managed-agents comes first, and then requests use both `managed-agents-2026-04-01` and `dreaming-2026-04-21` as beta headers. Zero data retention (ZDR) is unavailable unless the setup is self-hosted Managed Agents under Legacy ZDR, and session transcripts remain until they are deleted, sessions being stateful resources. These terms govern the research preview feature of the Claude API that reviews past sessions to reorganize an agent's memory store: Claude Managed Agents Dreams.